The HIPAA configuration is an organization setting on Claude Enterprise plans for organizations that handle protected health information and have a Business Associate Agreement with Anthropic. It sets minimum app versions: Claude Code v2.1.285 or later, and Claude Desktop v2.19675.0 or later. An organization whose developers work in both the terminal and the Claude Desktop app has to update both products. These numbers aren't permanent, since Anthropic raises the minimum version over time.